Pausing, resuming, deleting or simply inspecting an existing Poptin campaign carries two risks: mistaking which state the campaign is in, and letting delivery continue unintentionally. The Claude marketplace plugin Email Campaigns - Automations.app includes a skill that is described as carrying out those four operations while avoiding both errors. It is listed under the name `control-poptin-campaign-delivery`.